**Top-level fields of the Retrieve remote session messages response**

The response from the Claude Compliance API's Retrieve remote session messages endpoint has three top-level fields. `data` is the array of transcript entries, `next_page` is the pagination token, and `session` holds the session's metadata. Four `session` fields are always null on this endpoint: `started_by_user`, `user.email_address`, `claude_project_id` and `slack`. The fields `session.user.email_address` and `session.started_by_user` should be read from the remote sessions list endpoint instead.